`?->`, PHP's nullsafe operator, sits between `type` and `value` when code reads a Claude API error type with the Anthropic PHP SDK. After `\Anthropic\Core\Exceptions\APIStatusException` is caught, `type` is accessed on the exception and `value` gives the string, for instance `"overloaded_error"` or `"rate_limit_error"`:

```php
try {
    $message = $client->messages->create(
        model: 'claude-opus-5-6',
        maxTokens: 16000,
        messages: [['role' => 'user', 'content' => 'Name three rivers.']],
    );
} catch (\Anthropic\Core\Exceptions\APIStatusException $e) {
    $errorType = $e->type?->value;
}
```